A managing director skims decks by reading only the titles, and she is tired of slides that pack three arguments under a vague label. She wonders whether a deck built by an unattended agent will be any easier to read. The pptx-author skill in Anthropic's financial-services repository, which writes .pptx files in headless managed-agent runs, has a convention for this: "One idea per slide." The title states the takeaway, and the body supports it. A slide therefore leads with its conclusion and uses its content as evidence for that conclusion. The skill's conventions mirror those of the `pitch-deck` skill, which is the live-Office counterpart, so file-based decks are written to the same rules as decks edited live.